*Four of us use Claude in a Slack group DM, and I also message it privately. Our admin is switching Claude Tag to approved channels only. Which of those survives?*

The two are treated differently. The steps that turn Claude Tag off by default also turn Claude off in group direct messages, so your four-person conversation is affected. One-to-one direct messages aren't covered by those steps.

If your admin wants to limit one-to-one direct messages as well, "Limit Claude Tag to specific channels" in the Claude Tag documentation explains how: https://claude.com/docs/claude-tag/admins/restrict-access#limit-claude-tag-to-specific-channels. Part of the off-by-default procedure uses the Claude Tag API, which is in beta and available to Claude Enterprise organizations only.